**Q: So if I give Claude a supplier bill through the Taokeh connector, it's booked right away and I'm finished?**

No, one step remains, and a person has to take it. When you hand Claude a receipt or a supplier bill, it files a pending draft in Taokeh, the accounting software for Malaysian small businesses. That draft is not yet posted to the ledger. Someone in your company checks the draft against the original document and approves it in Taokeh, and only that approval posts it. Until the approval happens, the bill exists as a pending draft, so the person reviewing it needs the original receipt or bill to compare.